`src/claude_agent_sdk/` is the main package of the Claude Agent SDK for Python, according to the CLAUDE.md file in the anthropics/claude-agent-sdk-python repository. Three of its modules have a stated role. `client.py` holds ClaudeSDKClient, which is for interactive sessions. `query.py` holds the one-shot query function. `types.py` is where the type definitions are kept.